Match conditions on a federation rule, the Workload Identity Federation resource that maps JWTs to a service account for Claude API access, carry a minimum requirement. At least one of these three must be set:

- `subject_prefix`, an exact or prefix match on the subject
- `claims`, a map of exact claim values
- `condition`, a Common Expression Language (CEL) expression for complex logic

A fourth matcher, an exact `audience`, may be added alongside any of them, but a rule that sets only `audience` does not meet the requirement.